A commercial bakery's staff app needs two screens: an overview of the tools employees have asked to connect to Claude Enterprise, and a drill-down showing each ask. The developer was planning to build both from a suggestion form.

The Admin API's Connectors API already offers both levels:

```http
GET /v1/organizations/connector_requests
GET /v1/organizations/connector_requests/{directory_connector_id}/requesters
```

The first returns one entry per connector that current members asked for, with who decided and a status of `pending`, `approved` or `denied`. Appending `/{directory_connector_id}` retrieves one such entry. The second returns one entry for each time a current member asked. `{directory_connector_id}` is the request's `directory_connector.id`.

Send `anthropic-beta: ce-connectors-2026-09-16` every time, or the endpoints return 404 Not Found. A Compliance Access Key needs `read:compliance_org_data` and the Compliance API on. The API is in beta for Claude Enterprise and unavailable with HIPAA readiness enabled.